**Tracing calls from a C# application that uses Anthropic's AWS package**

A developer who wants the Anthropic C# SDK's activity to show up as spans in OpenTelemetry traces can rely on support built into the client itself. For the AWS package, that native tracing was introduced on 2026-10-14 as a client feature. The release that delivered it was version 0.6.0 of Anthropic.Aws, which followed version 0.5.0 from 2026-06-09.